Claude Code's automated security reviews come with three recommended practices. Run the `/security-review` command before committing significant changes. Configure the security review GitHub action, which reviews pull requests automatically, for all repositories that contain production code. Consider adjusting the filtering rules, which reduce false positives, based on the team's specific security requirements and the characteristics of its codebase.